**`--force-conflicts` when a reinstall is retried**

`--force-conflicts` belongs on `helm install` in one situation during a reinstall of the self-hosted Claude Managed Agents sandbox chart on GKE: the failed attempt conflicted on `.spec.replicas` and nothing else. Whatever the failure was, correct its cause and run the whole step again:

```bash
kubectl -n cma delete sandboxtemplates,sandboxwarmpools --all
kubectl -n cma delete secret -l owner=helm,name=cma
helm install cma kubernetes/chart --namespace cma -f cma-values.yaml --wait --force-conflicts
kubectl -n cma rollout restart deployment
```

Leave the flag off for other errors. Never clean up with `helm uninstall`, which would remove the network policies of the sandboxes.